**The `tools` list of `anthropic_beta_bedrock_agent`**

`tools` is a list on `anthropic_beta_bedrock_agent`, the Anthropic Terraform provider's resource for a Managed Agents agent on Amazon Bedrock. The schema for an entry in the list has four attribute blocks, and every one is optional:

- `agent_toolset_20260401`
- `custom`
- `mcp_toolset`
- `memory_toolset_20261030`

The provider is in public beta, and its example agent has a single entry that uses the first block, left empty:

```terraform
tools = [{ agent_toolset_20260401 = {} }]
```